"Reduce hallucination" appears among Anthropic's recommended guardrails for a Claude support chatbot. The step consists of implementing fact-checking mechanisms and citations, so that responses are grounded in the information provided to the chatbot. Anthropic's cookbook includes an entry on using citations at https://platform.claude.com/cookbook/misc-using-citations. Reducing hallucination is one of seven additional steps for strengthening the input and output guardrails of a chatbot deployed for customer service.